A team producing translated product listings files a "bad orchestration logic" bug each time a batch dies with `program_error`. Half of those tickets turn out to involve an external tool server that was failing.

The batches are workflow runs in Claude Managed Agents dynamic workflows (beta, header `managed-agents-2026-04-01`). A `result.error.type` of `program_error` on `workflow_run.status_ended` means the workflow failed, and that covers three cases:

1. The workflow's code failed.
2. The workflow let a failure on one of its threads, or in creating one, end the run. A thread is one agent's context-isolated event stream.
3. The workflow broke a rule for workflows that is not a limit.

The second case includes threads that failed because of a dependency. The value alone therefore can't separate faulty workflow code from a broken dependency. Before assigning blame, the team should look for `session.error` on the failing thread's stream, where dependency failures are reported.